**Self-serve debugging of context issues in Claude Code**

When context problems come up in Claude Code, users have a command for investigating them without outside help. It first shipped in release 1.0.86, became available on Bedrock and Vertex with release 1.0.126, and received a fix in 2.0.8 to correct the counting of thinking blocks. The command is `/context`, typed as a slash command in a Claude Code session.